**Q: Which Medicaid drug datasets feed which detectors in Anthropic's healthcare fraud-detection skill, and how often do they update?**

The skill's REFERENCE-DATA.md in anthropics/healthcare maps two of them. Detector D23 uses NADAC, a drug acquisition cost dataset that is published weekly, with this URL hint:

```
download.medicaid.gov/data/nadac-…-<MM-DD-YYYY>.csv
```

Detector D16 uses State Drug Utilization Data, a dataset on data.medicaid.gov that is published annually and broken out per state × NDC × quarter, where NDC is the drug code. Both datasets are fetched on demand for their detector rather than through the skill's bulk `SOURCES` list.